Days or weeks of overhead used to stand between the start of a HubSpot Business Systems project and its real work, according to the team's manager. That time went to going through handwritten notes, comparing team members' versions and lining up reviews, all to finalize a Business Requirements Document, or BRD. Jon Blackwell, who manages Business Systems at HubSpot, described this as the process the team followed before it adopted Claude Cowork, in a Q&A published by Anthropic.